`tunnel_token_minted` is the Compliance API activity for the creation of a Claude Enterprise MCP tunnel token, whichever kind it is: a connect token or a setup token. Its counterpart, `tunnel_token_revoked`, records the revocation of either kind. The activity names do not differ between connect tokens and setup tokens, so alerting on this pair covers creation and revocation for both.